`Claude/Projects` in your home folder is the default location of the files of projects imported into Claude Desktop on Claude for Government. Removing an import does not clear these files. They stay on the computer until you delete them yourself. When the import you remove is a zip file import (data exported from Claude Desktop on another computer), its other data, such as memory and skills, also remains on the computer.